The lead-finder skill in Anthropic's Small Business plugin sets a target of 40 to 60 companies per list. Its sourcing guide argues that a five-hundred-row scrape looks impressive but gets ignored: the owner cannot tell which twenty to start with, and finding out takes more effort than the original manual process did. By contrast, it says, "Forty researched rows with a reason attached each get worked."